Broadening permissions did not help. A developer of a museum audio-guide app had one Claude API call rejected, so she attached the widest policy she could find, and the call was still refused. On Claude Platform on AWS, access runs through AWS IAM, and each supported route maps to an action in the `aws-external-anthropic` namespace: `POST /v1/messages` maps to `CreateInference`, for example. A public Claude API route with no entry in that route-to-action mapping is not available on Claude Platform on AWS, and the gateway denies it.

This explains why `AnthropicFullAccess`, which grants `aws-external-anthropic:*`, changed nothing: the route has no action for a policy to allow. Before editing IAM again, she checks whether the method and path appear in the mapping. If they do, she grants the listed action. If they do not, the app has to stop depending on that route there.